**Q: What knobs does a `limited` environment have, and do all of them widen what web search and fetch can reach?**

A `limited` cloud environment in Claude Managed Agents (beta) has three networking settings:

- `allowed_hosts` opens the hosts you list to code in the sandbox, for any request. Go's module services are the exception.
- `allow_package_managers` opens the package manager hosts to sandbox code.
- `allow_mcp_servers` opens no host to sandbox code, since Managed Agents connects to MCP servers from Anthropic's servers.

As for the web tools, neither `allow_package_managers` nor `allow_mcp_servers` adds a host for web search or web fetch. Turning on either one won't let `web_fetch` read a site. For a site such as a help center, list its host in `allowed_hosts`.